**Q: My script runs in a Claude Code cloud session with a Console API key. Some calls give 403 and my file upload gives 404. How do I tell whether the session is blocking me?**

Both fit the block on other organizations' credentials, which starts the week of December 14, 2026 in Anthropic-hosted sessions with **None** or **Limited** network access. Console keys count as another organization's. With an API key, most blocked Claude API calls return HTTP 403 with this message:

```text
Access restricted by network policy. Contact IT Administrator.
```

File uploads and downloads return HTTP 404 instead. Some Managed Agents errors start with one of these:

```text
Requests sent from a sandbox with restricted network access
The organization that sent this request is not allowed from this sandbox
```